A developer at a publishing services company maintains a .NET pipeline that handles Word manuscripts. Editors now want the pipeline to catch spelling and grammar slips, produce versions in other languages, and rework passages automatically.

In the DevExpress Office & PDF File API plugin from the Claude marketplace, the matching skill is `devexpress-office-file-api-ai-powered-extensions`. The listing says it is for building .NET applications with the DevExpress AI-Powered Extensions for Office File API. Those extensions add NLP-powered document processing, meaning processing based on natural language techniques, and the listing names proofreading, translation and text transformation for Word among the capabilities. The editors' three requests line up with those three. With the plugin added to Claude, this is the skill that covers this part of the pipeline's work.